# Planning walkthrough: launching a web app in a second Claude API organization

A company has one Claude API organization with legacy zero data retention (Legacy ZDR). Under that arrangement, Anthropic does not store prompts or responses at rest after returning the API response, unless storage is needed to comply with law or combat misuse. The company creates a second organization under the same account for a web-based writing assistant. The draft plan contains two assumptions.

**Assumption 1: the new organization inherits ZDR.** It does not. ZDR is enabled one organization at a time on the Claude API, and the same holds on Claude Platform on AWS and Claude Models on Google Cloud (Anthropic managed). Anthropic's account team must enable it for the new organization, even though the first organization on the account already has it.

**Assumption 2: the page's script can call Claude from the user's browser.** This fails once the organization has a ZDR arrangement, because the Claude API rejects that organization's cross-origin (CORS) requests.

The revised plan has three steps:

1. Raise the ZDR request with Anthropic. The contact for the Claude API is the Anthropic sales team. A customer on Claude Platform on AWS or Claude Models on Google Cloud (Anthropic managed) would go to their Anthropic account representative instead.
2. Treat the second organization as having no ZDR until the account team has enabled it there.
3. Route traffic through the company's own back end. The browser sends the user's text to that back end, which calls the Claude API and passes the reply to the browser.